**Choosing how to obtain an `org:admin` access token in a Claude Console organization**

An access token with the `org:admin` scope is a short-lived credential that lets a program manage a whole Claude Console organization. Two routes lead to one, and the right route depends on who will be making the calls.

*Is the caller an automated job on a platform that has an identity provider?* Use Workload Identity Federation (WIF). An admin sets up a federation rule that grants the `org:admin` scope, and the job gets its token by way of that rule.

*Is the caller a person typing commands in a terminal?* That person signs in with the `ant` CLI and requests the `org:admin` scope. Two conditions apply first. The person must hold the admin role in the organization, and the installed `ant` CLI must be the latest version. To confirm the version, run the command below and compare what it prints with the newest release listed at github.com/anthropics/anthropic-cli/releases.

```bash
ant --version
```

For the terminal route, the scope is requested with the `--admin` flag:

```bash
ant auth login --profile admin --admin
```

The flag is additive. A sign-in already asks for certain scopes, and `--admin` puts `org:admin` on top of them.

Consider the reach of this sign-in before choosing it. An ordinary `ant` sign-in operates inside a single workspace. An admin sign-in is broader: it can change things anywhere in the organization. It is the route for a person who has organization-wide work to do, such as inviting members, which by default only a token can perform and a Console Admin API key cannot.